**The `zra:` scope prefix**

`zra:` is the prefix of the granular OAuth scopes for Zoom Revenue Accelerator. In the granular scopes reference of the partner-built Zoom plugin for Claude, the product's Accounts and Conversations endpoints are listed with an unsuffixed scope and an `:admin` scope, and no `:master` scope appears. "Get indicators settings", for instance, takes `zra:read:indicator` or `zra:read:indicator:admin`. One endpoint departs from the pair: "Get a user's playlist" has only the unsuffixed `zra:read:list_conversation_playlists`.